When a large set of legal documents is hard to search or analyze, organizing it by parties, dates, contract terms, and specific clauses makes it more manageable. Claude can pull out those details and categorize them efficiently, a capability that suits compliance checks, contract management, and searchable legal databases particularly well. Needing this kind of help is a key indicator for using Claude, and the capability is called automated extraction of key metadata.